**Collectors named in an administrator-managed settings document (Claude for M365)**

An administrator-managed settings document, such as the one the Enterprise Admin Console delivers, can name a custom OpenTelemetry collector for the Claude for M365 add-in's telemetry. That document also decides what the collector gets. The collector receives only the kinds of content the document selects, and if it selects none, no conversation or tool content is delivered. Collectors set in the manifest, Entra ID claims, the claude.ai admin console, or by a bootstrap endpoint differ: they receive prompt content and tool inputs and outputs.